Edits that arrive after a Sign in with Claude app (beta) goes live can send it into another review and limit sign-in. New return addresses for the browser face a stricter rule then too: apart from exemptions in the domain rules, such as `127.0.0.1`, they have to be on a domain whose control has been proven. Avoiding both problems takes a check in the Claude Console before publishing: confirm that the homepage's hostname won't change and that the app's list of redirect URIs is complete.